**There are plenty of models out there, so I'm curious: what made WRTN go with Claude? Was it about Korean?**

Korean was central. WRTN, the consumer AI aggregator in South Korea and Japan, selected Claude for how naturally it engages with users, particularly in that language. In Anthropic's case study, WRTN CPO and co-founder Djay Lee said: "Claude has a more natural Korean tone and emulates human language better, understands intent, and knows how to speak sentimentally." There was a second reason as well. In WRTN's view, Claude followed prompts more strictly than other models, which made it well suited to character-based interactions. Both comparisons are WRTN's own assessment.